The GitHub App that Claude uses is its route to the repositories listed in a Claude Tag Bundle. It's installed in a connected GitHub organization, and that installation sets which repositories the App reaches. A Bundle entry in the form `owner/*`, such as `acme-labs/*`, follows that reach: it covers each repository that the App reaches in the `acme-labs` organization, including any that the App reaches at a later point. Bundle lists can be managed with the Claude Tag API, a beta for Claude Enterprise organizations only.